Priya runs a small tutoring service, and months ago she set up a place where her Claude agent keeps notes between conversations. She still has its identifier in a config file, but she can't remember what she named it or when it last changed.

The Claude API has a beta endpoint for this lookup: Retrieve a Memory Store. A memory store is a named container for agent memories in Claude Managed Agents, and Priya can fetch one with an HTTP GET:

```
GET /v1/memory_stores/{memory_store_id}
```

She replaces `{memory_store_id}` with the ID from her config file. Anthropic's example requests for this beta endpoint send the header `anthropic-beta: agent-memory-2026-07-22`. The example response includes `name`, `description` and `updated_at`, which are the details she had forgotten.